Omar, a game developer, leaves a hosted Claude Code session waiting on a permission prompt while he goes to lunch, and the container restarts before he returns. He also pastes many screenshots of rendering glitches and wants Claude to work with them as files without stopping for approval.

Claude Code 2.1.275, released on September 17, 2026, covered both situations. Hosted sessions were changed to keep an unanswered permission prompt up after a container restart instead of asking again, so Omar answers the prompt that was already showing.

For the screenshots, the release improved the handling of pasted and attached images: they are saved where Claude can open them as files with no permission prompt. That holds in Desktop and VS Code too.